**Q: Before I pitch this to my team: if Claude Cowork audits our marketing images against the brand guide, what do we get back at the end?**

Three things. The main part is a list of violations grouped by type, where each item gives the filename, the issue, the guideline value next to the asset's value, and a confidence rating. One line might read:

```
email-header-march.png · banner is #0052B3 (guide: #004B9F) · high
```

Next comes a count of compliant assets, for example "189 assets pass all checks" in a 200-file audit run with Claude Opus 5.5. Last is a short "less certain" block, which collects the items worth opening yourself because Claude is not sure they are real violations.